**My bill didn't drop after moving instructions into `messages`**

*We stopped editing Claude's top-level `system` field and now append `role: "system"` messages on `claude-opus-5-6`. Input costs look the same. What did we miss?*

Check whether your requests include `cache_control`. Prompt caching in the Claude Messages API is opt-in. Without either the top-level field for automatic caching or an explicit breakpoint, nothing gets cached, and each request is charged the regular input token price for the whole conversation. Add this at the top level of the request:

```python
cache_control={"type": "ephemeral"}
```

Once caching is enabled and the conversation meets the minimum cacheable prompt length, your approach pays off. An appended mid-conversation system message leaves the cached turns byte-identical, so the request carrying the new instruction reads them from cache rather than processing them a second time.